**Which Manual mode sessions request a provider review?**

An administrator who runs Claude Desktop through an LLM gateway may see safety review requests from users who never selected Auto mode. In Claude Desktop 19.28495.1 or later, those requests can come from sessions in the Claude tab that are set to **Manual** mode, because they also ask the model provider behind the gateway to review actions, as Auto mode sessions do. Code sessions are the exception: when they run in **Manual** mode, they request no review of shell commands.